**Six details to log for each earlier bid**

Which funder or agency received the application, what the opportunity was titled and numbered, when it was dated, how much was requested, how it turned out, and what score or debrief came back, where one exists: these details describe an earlier grant application or proposal. Together they form the index entry that Anthropic's Small Business plugin creates for each past submission through its grant-rfp-writer skill.